**Q: We're going to have dozens of credentials in one vault and I'll never remember which is which. Can I label them, or tag them by team?**

You can do both when you create the credential with the Claude API's beta endpoint `POST /v1/vaults/{vault_id}/credentials`. Two optional body parameters sit beside `auth`. The first, `display_name`, is a human-readable name of up to 255 characters. The second, `metadata`, is a map of arbitrary keys to string values. It holds at most 16 pairs, with keys up to 64 characters and values up to 512 characters.

```json
{
  "auth": {
    "type": "static_bearer",
    "token": "YOUR_TOKEN",
    "mcp_server_url": "https://mcp.example.com"
  },
  "display_name": "Issue tracker token",
  "metadata": {
    "team": "support",
    "stage": "staging"
  }
}
```